Users of a home-repair advice app ask Claude a question, go off to look under the sink for ten minutes, and come back with a follow-up. Those follow-ups fail, while quick back-and-forth chats work fine.

The app relies on message threads, a beta feature of the Claude Messages API that holds a conversation on the server. That storage is best-effort and brief. A thread expires 5 minutes after its last request, and each response that the API stores restarts the 5 minutes, which explains why fast chats keep going. The API deletes the thread no more than 1 hour after its last use.

A ten-minute pause is past the expiry, so the continue request gets a 404 with `error.details.error_code: "thread_not_found"`. The app handles this by sending the full conversation from its own copy in a new request with `"thread": {"type": "create"}`, `system` and `tools`.